Something has to watch a Claude Managed Agents (beta) environment's work queue and turn each session into a running sandbox. On Kubernetes, whether that is Amazon EKS, Google Kubernetes Engine, or another cluster of yours, a dispatcher can do the polling and give each session a dedicated pod. That dispatcher is part of the Helm chart named `cma-sandboxes`; Anthropic publishes both the chart and the images it runs.